By default, work delegated to a Claude Code subagent uses the same model as the main session. For a noisy job that gets handed off again and again, Lydia Hallie's "Maximizing the value of your Claude Code sessions" suggests not leaving it at that default. The fix it gives is to create a dedicated subagent definition for the job and set `model: haiku` (or `sonnet`) in it.